Accenture is a Global Premier partner in the Claude Service partners directory on claude.com. In its listing it describes itself as a global professional services leader with 779,000 people. The firm says that it helps enterprises reinvent with AI, cloud and digital technologies, and that it creates value through strategy, consulting, technology and operations worldwide.